# FAQ: things that seem to have disappeared in Claude Code 2.1.333

Each answer describes a deliberate change in version 2.1.333, dated November 30, 2026.

**Why does `/radio` or `/stickers` not run?**
Both were changed to need their built-in plugins running, as were the shipped spinner tips and words, example prompts and the tab title's mark. The message for a command whose built-in plugin is off or not running names the plugin as `/plugin` lists it, so look for that name there.

**Will `spinnerTipsOverride` tips and `spinnerVerbs` vanish with those plugins?**
No. They still show.

**What can I switch off in `/plugin`?**
The release made built-in plugins of the terminal progress bar, `/radio`, spinner tips and the tab title's busy mark, all of which can be turned off there. The progress bar was also changed to follow the tab's busy status. The spinner and turn-end words became a built-in mod with the same off switch in `/plugin`.

**Why does `/team-onboarding` not offer team sharing?**
On Team and Enterprise plans, the offer was limited to sessions on your claude.ai login. Check which login the session uses.

**Where did my uploaded file go after compaction?**
Uploaded files, downloads and saved tool results stopped being re-attached once a compaction finishes. Claude can read them again when it needs them.